Mira runs the front office of a veterinary clinic. The clinic keeps its recurring procedures in Process Street, and she would like to look things up in that data, and change it, while working in Claude. She wants to know whether a ready-made connection exists.

One does. Process Street is listed on the Claude marketplace at claude.com with the tagline "Explore and update your Process Street data." The listing's address is https://claude.com/marketplace/plugins/process-street, and it carries an "Add to Claude" link that opens in a new tab. The tagline names both things Mira is after, reading and changing, and the listing says users can ask questions about their workflows, runs, tasks, users and data sets and take action on them safely.